**I heard Anthropic expects AI to take on most debugging and maintenance too, not only writing new code. Is that what its 2026 Agentic Coding Trends Report predicts?**

Yes. Under the prediction it labels "evolution of abstraction," the 2026 Agentic Coding Trends Report forecasts that most of the tactical work of writing, debugging and maintaining code shifts to AI. The wording is "most," not all, and it is a prediction rather than a measured result. In the same forecast, engineers focus on higher-level work, with architecture, system design and strategic decisions about what to build given as examples.